**Code review: a request check that blocks nothing**

A pull request adds interception to a driver for the browser toolset (`browser_toolset_20260801`) in the Anthropic TypeScript SDK's beta helpers. The constructor stores the policy with `this.policy = options.urlPolicy`, and the driver's request handler calls this method of its own:

```ts
private async allowRequest(url: string): Promise<boolean> {
  try {
    this.policy?.({}, url);
    return true;
  } catch {
    return false;
  }
}
```

**What is right.** Keeping a copy of the policy is necessary, because the toolset does not expose it. Interception is necessary too: the SDK shows `urlPolicy` only the address the model asks `navigate` to open, so redirects, subresources and page-started navigations escape it.

**Blocking issue.** The call is missing `await`, and an async policy refuses nothing until it is awaited. The line should read:

```ts
await this.policy?.({}, url);
```

The handler must abort the request on any exception. When the refused request is a navigation that a page started, report a `{ type: 'navigation_refused' }` state change.

**Policy contract.** A `urlPolicy(ctx, url)` allows by returning nothing and refuses by throwing `ToolError`. If none is passed, `navigate` is not checked. The SDK hands it the model's string untrimmed, unnormalized and without an added scheme, and it skips the policy for `back`, `forward` and `reload`.

**Deployment.** Interception misses some requests, so add egress rules limiting the browser's container to the hosts the task needs. Restrict the DevTools port to the model loop's host; left open, it is unauthenticated full control of the browser that bypasses the policies and `confirm`.

**Approvals.** URL checks do not replace `confirm`, the approval callback. It sees the member, the input and the tab's URL, but not the effect of a click. Have it ask a person for `javascript_exec` and `file_upload` everywhere, and for clicks, `type`, `key` and `form_input` on sites that allow purchases, messages or accepting terms.